Marcus runs release engineering at a small game studio. He wants one piece of his Claude Code plugin to run when a teammate asks for it by name, and another to be picked according to the work at hand. He needs to know which component type behaves which way.

Anthropic's plugin-dev plugin covers this in the component-patterns reference of its plugin-structure skill, under the activation phase, meaning the moment when a component is used. A command starts with the user: the user types a slash command, Claude Code looks it up, and then executes it. An agent starts with the work: a task arrives, Claude Code evaluates the agents' capabilities, and it selects an agent.

By that description, the piece that a teammate calls by typing its name fits a command, and the piece chosen by capability fits an agent.